A librarian at a legislative research office reports that Claude for Government showed him **Sign-in not completed**. The tenant administrator's habit in such cases is to ask the person to try again several times and describe each screen over the phone.

The page has two meanings. Either the sign-in was canceled, or the exchange between Claude for Government and the agency's identity provider failed. The identity provider is the service that members sign in through, such as Microsoft Entra, Okta, or ADFS.

The title alone doesn't say which of the two happened, so the administrator's next step is to run **Test sign-in** in Claude for Government. It names the likely cause, which gives her something specific to work on in place of the librarian's descriptions.